For a morning meeting, a portfolio review or a presentation to a risk committee, an analyst can bring a short summary of where an investment thesis stands. Written as concise markdown or as a Word document, it combines the scorecard of thesis pillars with recent updates and the current level of conviction. That deliverable is the final output of thesis-tracker, a skill Anthropic includes in the anthropics/financial-services repository on GitHub.